Google Cloud Support and Anthropic Support divide responsibility for Claude Models on Google Cloud (Anthropic managed), the Anthropic-run Claude API that you reach through a Google Cloud project. The subject of the problem decides which one to use:

- **Google Cloud Support** (https://cloud.google.com/support): your Google Cloud account, access, and billing.
- **Anthropic Support** (https://support.claude.com/en/articles/9015913-how-to-get-support): Claude itself, including models, API errors, and rate limits.